A junior developer has inherited a server from a colleague who left. She knows CrowdSec is on it, but she is unsure how it was deployed, where the installed copy came from, or whether it is current. She wonders how much of this she must work out before asking Claude for help.

According to its Claude marketplace listing, the CrowdSec skill handles these first steps itself. The listing says the skill automatically detects the user's environment, verifies that the user is running an up-to-date version from the official repository, and routes requests to the right operational workflow. The environments it covers are bare-metal/systemd, Docker and Kubernetes.

These steps address both of her unknowns, the kind of deployment and the version. She describes her goal in natural language, for instance with the listing's example prompt "Check CrowdSec health and show me current metrics".